Implementers keep asking Yusuf the same thing about the add-on he wrote for the Model Context Protocol (MCP): what should happen when the other party has never heard of it? He has been answering by email, one person at a time.

The answer belongs in the extension itself. For an MCP extension, an optional addition to the protocol, it is good practice to document the expected fallback behavior. Two cases show the range. A server offering UI-enhanced tools should still return meaningful text content for clients that don't support the UI extension. A server that requires a specific authentication extension, on the other hand, can reject connections from clients that don't support it. Yusuf should state which kind of handling his extension expects, following MCP's graceful degradation rule: the supporting side falls back to core protocol behavior, or rejects with an appropriate error if the extension is mandatory.